An engineer's monitoring dashboard for a TypeScript Agent SDK service plots how many user messages are waiting after each turn. One night a session crashes, the parser hits a missing value, and the totals for that last entry read zero. He suspects a parsing bug.

This is expected behavior of `queued_turn_count`, the field on `SDKResultMessage` (Agent SDK v0.3.242 or later) that counts messages sent with `origin: { kind: "human" }` still waiting in the command queue. The final result that Claude Code emits after a crash or a fatal startup error omits the field, and that result may carry zeroed totals. His parser needs to accept a result without `queued_turn_count` and keep "absent" distinct from `0`. He should also avoid reading the totals on such a result as a record of what the session did, because they may be zeroed.